A developer of a meeting-minutes tool is replacing a workspace API key with tokens obtained through the company's identity provider. Two settings are undecided: what the temporary token may do, and how long it lasts. The team would like it to expire after fifteen minutes.

Both are set on the federation rule, the Workload Identity Federation resource that maps an incoming JWT to a service account.

- `scope` is the OAuth scope granted on the minted token. Its default, `workspace:developer`, grants the same access as a workspace API key. Some products lock the scope when a rule is created from their flow.
- `token_lifetime_seconds` accepts 60 to 86,400 and defaults to 3,600.

The developer leaves `scope` at `workspace:developer` and sets `token_lifetime_seconds` to 900, which is fifteen minutes and inside the allowed range.